**Capping a new agent session at $1.25 in Python**

To hold a Claude Managed Agents (beta) session to $1.25 of list-priced spend, express the figure as 125 US cents and supply it when the session is created. With the Python SDK, the value goes inside `max_list_cost`, next to a `type` whose only value is `"limit"`. Together these two make up the optional `budget` field.

```python
session = client.beta.sessions.create(
    agent=agent.id,
    environment_id=environment.id,
    budget={
        "type": "limit",
        "max_list_cost": {"amount": "125", "currency": "USD"},
    },
)
print(session.id, session.budget.max_list_cost.amount)  # sesn_01... 125
```